A podcast tool turns long transcripts into show notes. Its response handler was written for Claude Haiku 3 and checks why the model stopped against a short fixed list. Any value outside that list crashes the job with an "unknown case" exception.

The value being checked is `stop_reason`, which a Messages API response uses to report why generation ended. Code that migrates from Claude Haiku 3.5 or Claude Haiku 3 to Claude Haiku 5.5 needs to handle two more stop reasons: `refusal` and `model_context_window_exceeded`.

Before pointing the tool at `claude-haiku-5-5`, the developer adds a branch for each exact string. In this product, both branches hold the episode back from automatic publishing and log which of the two values arrived, so an editor can see why the notes need attention.